**Running a Claude Managed Agent on a recurring schedule**

If a schedule, not a person or an event, should trigger the agent, application code does not have to start each run. Claude Managed Agents can create the session by itself at every firing, so there is no kickoff to send session by session. Set this up once as a deployment: pass `schedule` and `initial_events` to `deployments.create()`.